**Moving retained prompts and responses to a new Cloud Storage bucket**

Open Safety Cases come first when a platform wants its retained Claude data to go to a different bucket. These cases flag possible misuse, and the platform answers each one and waits for it to close. Next is Terraform: `main.tf` gains a second module block and a second output, both under new names, and the commands are rerun. The platform then configures the new bucket's notifications and, signed in as an admin, saves it. That sequence is the bucket replacement procedure for Enterprise Frontier Safeguards (EFS), in beta on Claude Models on Google Cloud (Google managed).